**Sanity check on my `ant` login for organization webhooks**

*I need an admin OAuth token that works on Anthropic's `/v1/organizations/webhooks`. Which parts of the login command actually matter?*

Three parts matter if you want a token bound to no workspace: a new profile, `--scope "org:admin"` with no other scope, and `--base-url https://api.anthropic.com`.

```bash
ant auth login --profile admin --scope "org:admin" --base-url https://api.anthropic.com
unset ANTHROPIC_BASE_URL
export ANTHROPIC_AUTH_TOKEN=$(ant auth print-credentials --profile admin --access-token)
```

Pick another profile name if `admin` already exists. The resulting token can use the organization webhooks endpoints, which refuse tokens bound to a workspace other than the Default Workspace. Unsetting `ANTHROPIC_BASE_URL` keeps a proxy or gateway named there from receiving the admin token. Leave `ANTHROPIC_API_KEY` unset too, or the CLI and the SDK will use the key.